**Q: Designer hands me Figma files. Can Claude Code see them?**

It can with the figma-context-mcp server connected. That server exposes Figma designs to Claude in Claude Code. It is an MCP server, meaning that it uses the Model Context Protocol, which lets Claude Code connect to external services such as Figma through its built-in MCP client. Adding it follows the usual routine for any MCP server: stop your running Claude Code session, use `claude mcp add` with a server name and the command that starts the server, and restart Claude Code.